**Finding the token and the unfinished text after a pause**

When a Claude API turn pauses midway through a text block, finished and unfinished output arrive in separate places. The cut-off text appears as an `incomplete_text` item in `incomplete_content`, while blocks that completed stay in `content`. The token needed to continue, which represents the incomplete block, is under `stop_details.resumption`, whose type reads `available`. This layout is the paused response of the Resumable Messages beta.